A developer can work in Claude Code without ever being alerted that the spend isn't going under a cost code. Usage simply goes untagged when neither a project nor a tag has been set, and a warning exists only where the organization requires a tag. For Claude Enterprise admins rolling out project tags, this means telling users that they need to set a project or a tag for their Claude Code work.